**Does the API perform the clicks, or do I write code for each one?**

I declared `computer_toolset_20260801`, and Claude replied with a `tool_use` block named `type`. Nothing was typed.

**Answer:** Your application performs the actions. Write a handler function for each action type Claude might request, select it by the block's `name`, and pass it the block's `input`. The toolset has 17 member tools, including `screenshot`, `left_click` and `type`. This Python sketch uses placeholder handlers:

```python
def type_text(text):
    return f"typed: {text}"


def handle_computer_action(name, tool_input):
    match name:
        case "type":
            return type_text(tool_input["text"])
    # Add screenshot, left_click and the other members here
    raise ValueError(f"Unknown or unimplemented member: {name}")
```

Call it as `handle_computer_action(block.name, block.input)`. The Python and TypeScript SDKs also have a computer toolset class for this version, in beta. The pattern above is for handling calls yourself.